**Q: A colleague told me Legal Builder Hub recommends skills based on what you've been doing, and that it keeps bringing them up until you install them. True?**

The first half is true and the second half is mistaken. The Legal Builder Hub plugin in the Claude marketplace has a skill called `related-skills-surfacer`, which suggests community skills based on your recent activity in other plugins. It checks whether the community has built something relevant to a task. When there is something relevant, the skill's description says it "mentions it once, non-intrusively." A single mention is the design, so repeated prompting is not how `related-skills-surfacer` is described as working.